A major-version upgrade opened by an update bot turned out to be stubborn. Claude pushed several fixes to the github.com pull request, then stopped with one check still failing, and maintainer Adaeze wonders whether something broke.

The explanation is in the comment from PR Steward, the Claude Code feature that works on pull requests: `Claude PR Steward: I've used up this repository's limit for a bot's pull request, so I've stopped.` PR Steward posts this on pull requests that another service's bot opened, once it has used up the limit that the repository has for such a pull request.

Adaeze can finish the work herself, which may suit a single remaining failure. She can also comment `@claude steward`, and PR Steward starts again with the full limit.